**Switching between Haiku, Sonnet and Opus while keeping schema-bound JSON**

A pipeline that depends on JSON matching a schema can change Claude model families as long as the new ID is supported. For Haiku, the options are `claude-haiku-4-5-20251001` and `claude-haiku-5-5`. Sonnet offers `claude-sonnet-4-6`, `claude-sonnet-5`, `claude-sonnet-5-5` and `claude-sonnet-5-6`. Opus has `claude-opus-4-5-20251101`, `claude-opus-4-6`, `claude-opus-4-7`, `claude-opus-4-8`, `claude-opus-5`, `claude-opus-5-5` and `claude-opus-5-6`. All thirteen work with the structured outputs feature.